Questions about Safety Cases still reach a platform after its customer takes on their own bucket and their own review. The platform that offers Enterprise Frontier Safeguards (EFS) remains the contact for its customers on Safety Cases in either bucket arrangement. Sending such a customer off to general guidance won't address their situation: companies served through a platform fall outside what the Enterprise Frontier Safeguards FAQ covers.